**Q: Since the customer's Claude organization foots the bill, I figured its rate limits and account settings still govern the traffic. True?**

That's a mistaken assumption once you move them from their own API key to Linked billing (Claude Platform OAuth, a Beta Service). The customer pays, but the requests run in your organization, so your rate limits and your data terms apply.

These settings and agreements of the customer's don't apply to those requests:

- zero data retention
- business associate agreement (BAA)
- customer-managed encryption keys (CMEK)
- IP allowlist

Treat this as a cost to weigh before the migration. Requests from a customer who leaves their own key behind come under your rate limits from then on.